# Design note: team norms for where Claude Tag requests go

**Context.** In Claude Tag, Claude is part of the workspace, and people can reach it through direct messages (DMs), private channels and public channels. A team benefits from a common understanding of which to use.

**What the choice does not affect.** Claude handles its basic tasks in all of these spaces, so basic capability is no reason to prefer one over another.

**What the choice does affect.** Each place differs in who takes part in the work, in which tools Claude has available, and in where Claude keeps what it learns. The location also sets the audience for an answer: a reply in a public channel can be read by colleagues who would otherwise have asked the same question, and a reply in a DM goes no further than the person who asked.

**Norm.** A request that any team member could use goes in the public channel where that work is done. The public channel also wins whenever several places would be suitable.

**Exceptions.** A DM suits work that is one person's alone. A private channel suits work that belongs only to the group in it.

**Failure mode to avoid.** Routing everything through DMs and private channels hides useful work. Outside the two exceptions above, those spaces make things private with no need for it, and the rest of the team cannot see the result.